Three things get deleted in one Enterprise Frontier Safeguards (beta) repair on Amazon S3: the successfully deployed CloudFormation stack, the unused bucket it leaves behind, and any failed stack named as in the **Connect storage** dialog's command. The KMS key also remains after the stack is removed. You then run the dialog's command using the dialog's file. Do this only if the stack's **Created time** matches your first deploy for this bucket. It addresses a **Test setup** failure to assume the verify role after you altered `RoleDigest`.